The founder of a small payroll startup asks Claude whether a former customer contact's new employer would be a good fit. Judging that requires knowing what the startup sells and to whom.

The Common Room plugin's watchlist skill calls this "company context": what the user's company sells and who it sells to, its ICP. The skill tells Claude to load it only when a step uses it, meaning fit, ICP or positioning, and not for plain lookups. Rating a new employer's fit is such a step.

Claude looks for it in a fixed order. `Me.company` gives the company's name, domains and a summary. If that is empty, Claude looks the company up as an Organization, then searches the web. If neither helps, it asks the user, once per session, so the founder would be asked only after those options came up short.